An engineering manager wants one table of error titles and counts across every project her teams own, with columns she picks herself. In Sentry's UI this is the "Discover" or "Explore" feature, and the Sentry API reference in the sentry-api skill of Anthropic's claude-tag-plugins repository maps it to a cross-project, column-selectable query:

```
GET /api/0/organizations/{org}/events/?field=title&field=count()&dataset=errors&statsPeriod=14d
```

The `field` parameter repeats once per column and accepts values such as `title`, `count()` and `p95(transaction.duration)`. She can also pass `query`, `sort`, `per_page`, `project` and `environment`, and set the time with either `statsPeriod` or `start`/`end`. The `dataset` parameter takes `errors`, `logs`, `profile_functions`, `spans`, `tracemetrics` or `uptime_results`. The values `transactions` and `discover` are legacy.